The lead of a Model Context Protocol (MCP) working group has a keen new volunteer who cannot yet open pull requests. Her workaround so far has been to copy the volunteer's patches and submit them under her own name while waiting for someone to send an invitation.

This problem belongs to the MCP Infrastructure Working Group, whose scope covers access and accounts: organization invitations, team membership, permissions and account provisioning. That scope explicitly includes letting authorized leads of MCP working groups invite contributors to the organization and manage access for their own groups, including contributors who cannot yet open pull requests. Two limits matter for her: the lead must be authorized, and the access she manages is for her own group. The capability is listed among the group's initial deliverables. Access is managed in the GitHub repository modelcontextprotocol/access.